**`web_fetch` and MCP tools: cost increases in Managed Agents 0.20.0**

`web_fetch` and MCP (Model Context Protocol) tools both became more expensive in self-hosted Claude Managed Agents 0.20.0. Every `web_fetch` call gained an extra model request, which your inference provider bills. For MCP tools, each model request could carry up to 256 KiB more of their input schemas. The larger schemas bring a second risk, because a request that overflows the context window ends the session. Enable only the MCP tools that an agent needs.